**Q: I assumed a self-hosted Claude Managed Agents server would follow whatever token URL an OAuth server hands it. Is that right?**

No. Token endpoints are gated by the `mcp.allowed_hostnames` setting. Two kinds are affected: the endpoints that refresh `mcp_oauth` vault credentials, and the endpoints named by the OAuth authorization servers that you list for workload authorization grants. The server reaches either kind only when its host is in `mcp.allowed_hostnames`.

Related destinations are also under your control. The server connects to the MCP servers that you allow, to the Git hosts that you allow for the repositories that sessions use, and to the OAuth authorization servers that you list. If an authorization server names a token endpoint on a different host, add that host to `mcp.allowed_hostnames`.